# Test Plan: Edge Cases for a Managed Agents Event Loop in Rust

Before shipping a client for Claude Managed Agents (beta) built on the Rust SDK, confirm its behavior in the situations below. Event names are variants of `BetaManagedAgentsStreamSessionEvents`. A custom tool is one that the client executes, and `evaluated_permission` is the permission attached to a tool call.

| Situation | Expected behavior |
|---|---|
| Startup | `events.stream(&session.id)` is awaited before the user message is sent, since earlier events are not delivered on the stream. |
| An event type with no handler | The `_ => {}` arm ignores it and `try_next()` is called again. |
| `UserCustomToolResult` arrives, then the `AgentCustomToolUse` with that ID | The tool is not run, because `custom_tool_use_id` was recorded as answered. |
| `UserCustomToolResult` arrives for a call held as approved | The call is dropped from the pending approvals and never runs. |
| `AgentCustomToolUse` with `Deny` | The client sends nothing; the server supplies the answer. |
| `AgentCustomToolUse` with no permission, or one other than `Allow`, `Ask` or `Deny` | The tool is not run and the loop returns `anthropic::Error::other(...)`. The session stays open. |
| `AgentMcpToolUse` paused for approval | Approval logic gets both `mcp_server_name` and `name`, along with `input`. |
| `SessionError` | `event.error` is logged and reading continues; an idle or terminated event follows if the session gives up. |

The startup and MCP rows correspond to this code, where `events` is `client.beta().sessions().events()`, `send` is a helper around `events.send`, and `approve` is your own approval function:

```rust
let mut stream = events.stream(&session.id).await?;
send(BetaManagedAgentsEventParams::user_message("Run the build")).await?;

// Inside the AgentMcpToolUse arm:
let name = format!("{}/{}", call.mcp_server_name, call.name);
let allowed = approve(&name, &call.input);
```

Also verify that `approve` denies when the run is unattended.